**Q: Doesn't the Claude SDK remember which model took over after a refusal? I'd expect turn five to stay with the fallback that handled turn four.**

It remembers only through the state object that you give it. Client-side fallback, the beta SDK middleware that retries refused requests on your listed models, uses that object to record which model answered. You have to pass the same one with every request in the conversation.

Leave it out and there is no record of who handled turn four, so turn five starts with the first model again, and so does each turn after it. Keep the object for as long as the conversation lasts and include it on each call to the beta Messages method, such as `client.beta.messages.create`.